**Making sure the final answer lands in the history**

If a Claude API tool loop breaks out as soon as Claude stops requesting tools, and saves responses only after that check, the last reply of the turn is never stored. A follow-up question would then be sent without the answer or the reasoning behind it. Placing the save above the exit test avoids the gap (Python SDK):

```python
messages.append({"role": "assistant", "content": response.content})
if response.stop_reason != "tool_use":
    break
```

The exit test reads `response.stop_reason`, the field that equals `"tool_use"` while Claude is waiting on a tool.